The user message absorbs three jobs that prefill (a last assistant turn written by the caller) once did, because Claude Sonnet 5.6 rejects prefill with a 400 error. Against unwanted refusals, clear instructions there are usually enough. Context reminders belong in the user turn too. Continuations also move there, with wording such as:

```text
Your previous response was interrupted and ended with `[previous_response]`. Continue from where you left off.
```